When a user wants a contract reviewed, checked, summarized or explained, the AI Lawyer plugin on the Claude marketplace has a skill intended for that request. It applies to contracts and other legal documents stored in AI Lawyer, and it reports on a document's contents, its unusual parts and its omissions. This skill is called contract-review.